**Q: My understanding is that when `crm-autopilot` logs an activity involving someone who isn't in HubSpot yet, the new contact gets attached to the deal at the same time. True?**

True. The `crm-autopilot` skill in Anthropic's Small Business plugin has association rules requiring every HubSpot activity to be associated with the deal and with at least one contact. If a contact is created on the fly during activity logging, it is associated with the deal in the same operation, so the activity shows up on both the contact and deal timelines. One limit applies: during an activity-logging flow, the skill must not associate a contact with a deal unless that contact is actually a participant in that email thread or meeting.